A call to `/v1/messages/count_tokens` on Claude Platform measures a prompt before it is used to create a message. The feature behind that call, token counting, has been assigned a status for two data handling items. One concerns zero data retention, where eligibility comes with restrictions for Covered Models. The second is HIPAA readiness, and token counting is eligible under it.